Batch inference jobs on Amazon Bedrock leave a Claude request unable to receive or submit a resumption token for continuing a stopped turn, on `bedrock-mantle` as well as `bedrock-runtime`. Those two also lack message threads, and enabling resumption does not change that. To resume turns on `bedrock-runtime`, an application avoids Converse and calls the InvokeModel API, either streamed or unstreamed. These are the Bedrock conditions for Resumable Messages, a beta feature not offered in AWS GovCloud.